**Do I use my Anthropic API key when updating a deployment on AWS?**

*I've always sent `Authorization: Bearer $ANTHROPIC_API_KEY`. I assume that stays the same when I update a Managed Agents deployment on Claude Platform on AWS?*

It changes. That bearer header is how the call authenticates on the direct Claude API at `api.anthropic.com`. On Claude Platform on AWS, a request to the beta Update Deployment endpoint (`POST /v1/deployments/{deployment_id}`) is authenticated with AWS SigV4 request signing, using your AWS credentials. In curl, two options do this:

```bash
--aws-sigv4 "aws:amz:$AWS_REGION:aws-external-anthropic" \
--user "$AWS_ACCESS_KEY_ID:$AWS_SECRET_ACCESS_KEY"
```

The first turns on signing and includes your region and `aws-external-anthropic`. The second supplies the access key ID and secret access key, joined by a colon. An AWS session token travels separately in the `x-amz-security-token` header.